Before starting the Go edition of the Model Context Protocol (MCP) weather server tutorial, confirm that Go is installed and recent enough. The check is a single command, `go version`. The system requirement it needs to satisfy is Go 1.25 or higher. If Go is not installed yet, the place to download it is https://go.dev/dl/ on go.dev.

```bash
go version
```